Kwame, a data analyst, is packaging his first slash command for Claude Code. He has two questions: what label identifies the command, and where does the one-line summary come from that teammates will see when they look for help?

Both answers sit in the frontmatter, the settings block at the top of a skill file in the `skills/<name>/SKILL.md` layout. The example-command skill in Anthropic's anthropics/claude-plugins-official repository explains that `name` is the skill identifier and matches the directory name, while `description` is the short description shown in /help. The example lives in `skills/example-command/`, so its first field repeats that directory name:

```yaml
name: example-command
description: An example user-invoked skill that demonstrates frontmatter options and the skills/<name>/SKILL.md layout
```

Kwame therefore gives his directory and his `name` field the same text, and writes a brief `description` for his teammates to read in /help.